# How to use an AWS account that another Anthropic organization has used for EFS storage

Customer-owned storage in Enterprise Frontier Safeguards (EFS, beta) places a workspace's Sealed Safety Data in your own Amazon S3 bucket. In the Claude Console, **Test setup** may fail on one check whose message opens with "Another organization's External Storage". An External Storage is Anthropic's record of a bucket. The check fails if a different Anthropic organization has used part of your setup or if the bucket name is taken in a different AWS account, and storage destinations of a deleted organization can count too.

1. Keep the account if another organization has used it. That history alone doesn't force a move.
2. Verify that the file you deployed is the one the **Connect storage** dialog gives you for this bucket.
3. Rerun the test. Click **Test again** in the open dialog, or, after closing it, click **Finish setup** in **Storage destinations** followed by **Test setup**.
4. If the check still fails, choose a new bucket name and give the bucket its own key and roles. Go straight to this step when no other organization has used the account.
5. Begin the new bucket from **Connect storage**. **Finish setup** can't take a new name, because it retains the AWS account and bucket name entered earlier.
6. Tell your Anthropic account team if the new bucket fails the same way.

The message can also be the only failed check when you save a workspace. If the error sits under **Sealed Safety Data storage**, apply steps 4 and 5. If it sits under **Safety Case and Transcript storage**, contact the account team. Any other failed check calls for fixing its cause and saving again.